Same model, different instructions: that describes how some agents in a Claude Managed Agents (beta) workflow run relate to the session agent, the agent that the session runs. A workflow run executes a program the agent wrote, and that program can write a system prompt, a name and a description for an agent it defines. Such an agent runs on the session agent's model while following the prompt the workflow wrote. When the program provides no name, the server picks one. The term for an agent defined this way is inline agent.